**`WorkOrderStatus` in Infor M3**

`WorkOrderStatus` is the Infor M3 field that the Claude for Manufacturing plugin uses to judge the state of a production work order. While order lines and purchase orders are keyed on numeric codes, the plugin's ERP connector file has skills read work orders by the name held in this field. Two names count as closed: `OrderCompleted` and `OrderReady`.